**Dialogue: one bad message among several**

*A new reviewer and a team lead discuss a Safety Case, a request from Anthropic to investigate messages under Enterprise Frontier Safeguards (beta). They answer with a response file in their Case bucket.*

**Reviewer:** The case has several messages. We agreed that it's a violation, but I confirmed only one message as the problem. Where does that go?

**Lead:** The top-level `determination` judges the whole case, as `violation` or `no_violation`. Per-message findings go in `verdicts`:

```json
{
  "schema_version": 1,
  "case_id": "rvc_01Hq3Zt8KpWv5NcR2yLbXs7D",
  "submitted_at": "2026-11-25T16:02:10Z",
  "determination": "violation",
  "policy_categories": ["cyber"],
  "verdicts": [
    {
      "item_id": "msg_01XFDUDYJgAACzvnptvVoYEL",
      "determination": "violation",
      "policy_category": "cyber"
    }
  ]
}
```

**Reviewer:** Do I need an entry for the others?

**Lead:** No, the list can skip messages, and you can drop it altogether. You can't set it to `null`, list an `item_id` twice, or name a message that's outside this case. `policy_category` is optional and accompanies `violation`.

**Reviewer:** Why `cyber`?

**Lead:** It's in the case's own `policy_categories`, and we confirmed it. A violation takes one to four different categories. If nothing in the case's list fits, use `other`. Made-up labels fail, since each value must be one that a Safety Case can hold. A `no_violation` finding carries no categories.

**Reviewer:** I'll upload now and refine it tomorrow.

**Lead:** Finish it first. The first valid file that Anthropic reads is the one that counts, and you can't change it afterward. Also tell the infrastructure team to leave this workspace's safety data bucket and Case bucket alone until its open cases are answered and closed, or Anthropic might not read our file.